**The isDocument=true filter in Claude's Microsoft 365 connector**

`isDocument=true` is a filter that Claude adds to every query when it searches SharePoint and OneDrive files through the Microsoft 365 connector. As a result, Claude finds only files that the tenant's search index marks as documents. Files the index hasn't marked are missed, and no error is shown. This explanation applies only when SharePoint's own search finds a file and Claude doesn't.